Helen's bookkeeping agent adds an export tool when Claude delivers its final answer, and she schedules a compaction at the same moment. She expects the export tool's definition to have been sent, but it never went out.

The Anthropic Ruby SDK's beta tool runner behaves this way. With `betas: ["inline-tools-2026-09-15"]`, `#add_tools` and `#remove_tools` send tool changes as messages, but changes still waiting when the run ends are never sent. That holds even when `#compact_before_next_turn` compacts after that last turn. (This method, part of the `compact-2026-09-04` beta, has the runner replace its messages with a summary; on the last turn the runner compacts and then stops.)

```ruby
# while handling the last message of the run
runner.add_tools(export_ledger)  # never sent
runner.compact_before_next_turn  # compacts, then stops
```

Helen should add `export_ledger`, her own tool, before the first request or on an earlier turn.